`add_duration_to_datetime` is a tool in the Python reminder system of the Claude Academy course "Building with the Claude API". It adds a duration to a date and time on Claude's behalf. The course includes it because Claude isn't perfect at date and time addition. A Claude API application that calculates dates can give Claude a tool like this, so that a function does the arithmetic and Claude works with the returned result, for example by passing the date on to `set_reminder`.